**Q: When the report-builder skill needs numbers from several tools, does it query them one after another?**

No. The report-builder skill, part of Anthropic's small-business plugin in the anthropics/knowledge-work-plugins GitHub repository, has a data sources reference file at `reference/data_sources.md`. That file is a metric-to-connector mapping: it says which connected tool, such as QuickBooks, HubSpot or Shopify, supplies each metric in a report. Its opening instruction to Claude is "Pull everything in one parallel batch; never serially." A report that needs ledger figures, CRM deals and processor fees should therefore have all of those pulls made together in one batch rather than queued one behind another.